Null email addresses fill an entire column in a chess coaching app's log viewer. The developer thinks her parser is dropping the name of the Anthropic employee who viewed each message.

Her parser is fine. These are Access Transparency `anthropic_access` activities from the Compliance API Activity Feed, and they don't disclose individual employee identity. The `actor` object has the same value in every event:

```json
{
  "actor": { "type": "anthropic_actor", "email_address": null },
  "accessor_department": "Safeguards",
  "reason_code": "safety_review"
}
```

The other two fields in this excerpt hold the details worth displaying. `accessor_department` is a string naming the Anthropic team that performed the access, such as `Safeguards`. `reason_code` is an enum giving the reason for it, such as `safety_review`. She can replace the empty email column with a team column and a reason column.